Priya is making her first contribution to the anthropic-sdk-typescript repository. Her new helper can fail in a way that some callers will want to catch and recover from, and she is unsure how they will tell that failure from any other.

The repository's contributor guide, CLAUDE.md, answers this in the rules it sets for every client library. A failure that a caller may want to handle separately gets a type or value the caller can match on, and that type follows the SDK's existing error design. Priya should look through the existing error types first and reuse one before adding her own. If her helper produces a family of related failures, the family can have its own type. When her code catches a lower-level error and throws a new one, it keeps the original error as the cause.